# Worked example: counting paths in a Claude Security patch review

Suppose a reviewer in the Claude Security plugin for Claude Code, from the anthropics/claude-plugins-official repository, is dispatched to check a patch for a confirmed finding. The dispatch names `skills/claude-security/specs/patch-review-brief.md`, so the reviewer follows that brief as part of its dispatch.

The brief asks what an attacker can do, once the change is in place, that they should not be able to do. The reviewer therefore looks in two directions: for paths that the change opens, and for other routes by which the finding's own exploit can still be reached.

Imagine that the reviewer traces three routes. The first turns out to be closed. The second is a path that the patch opens. The third reaches the original exploit another way. Only concrete attack paths are reported, and a route found closed is not one, so the count is two rather than three.

The reply ends with one numbered line per path, each giving a one-word kind and then the request with the code it reaches, and the count comes last:

```
1 | opened | <the request and the code it reaches>
2 | still_reachable | <the request and the code it reaches>
PATHS: 2
```

Here `opened` marks the path that the change opens, and `still_reachable` marks the finding's exploit reached by another route. If the second path led to a credential, the reviewer would identify that credential by the file and line where it sits, since the brief forbids naming one by its value.